**`appendPlugins` in Claude Code**

`appendPlugins` names the managed plugins whose mods run after every mod a user installs, following the order of the list. Its counterpart, `prependPlugins`, covers mods that run before user-installed ones. If the same plugin id appears in both keys, Claude Code prepends it. This managed settings entry places the `acme-audit` plugin from the `acme-tools` marketplace after user mods:

```json
{
  "appendPlugins": ["acme-audit@acme-tools"]
}
```